The `--json` flag changes the output format of `claude plugin validate`, the Claude Code command that checks plugin manifests, marketplace manifests, and directories of skills, agents, and commands. With the flag, the validation report comes out as one JSON object. Exit codes stay the same as in a run without it. The flag requires Claude Code v2.1.259 or later.

```bash
claude plugin validate ./my-plugin --json
```